A sailing school's passage-planning assistant keeps one chat going for a two-week voyage. To stop the history from outgrowing the context window, its developer deletes the oldest messages, and the assistant forgets early route decisions.

Threshold compaction on the Claude Messages API fits better. Once input tokens reach a trigger, 150,000 by default and at least 50,000, the API summarizes older context partway through an ordinary request.

Turning it on has two parts. The request body carries a `compact_20260112` edit in `context_management.edits`, and the request also needs the beta header `compact-2026-01-12`. The header is required because threshold compaction is in beta, on select models. Beta headers give access to experimental features and new model capabilities before these become part of the standard API.